**Which response fields should I log to see how much input a cached Claude API request put in the context window?**

Log three of them, all from `usage`, the field in every Claude API response that reports what the request consumed. Once prompt caching is in play, the input count is divided among `input_tokens`, `cache_read_input_tokens`, and `cache_creation_input_tokens`. Each one occupies the context window, so add them together:

```
total input = input_tokens + cache_read_input_tokens + cache_creation_input_tokens
```

Recording only one of the three understates your input whenever the other two are nonzero. The output Claude generates for the turn, extended thinking included, counts toward the window on top of that total.